`apiKey`, `authToken` and `configurationProvider` are the credential setters in the Anthropic Java SDK v3 (Claude API version `2026-10-21`), available on the `AnthropicOkHttpClient`, `AnthropicOkHttpClientAsync` and `AnthropicBackend` builders. Set at most one. With two on one builder, `build()` throws an `IllegalStateException` that names them. A `null` or an empty `Optional` does not count.

```java
// v3: build() throws an IllegalStateException
AnthropicClient client = AnthropicOkHttpClient.builder()
    .apiKey(apiKey)
    .authToken(authToken)
    .build();
```